# Choosing an Entra ID sign-in flow for Foundry in Claude Desktop on 3P

When Claude Desktop on 3P uses Azure AI Foundry as its inference provider, users can sign in through Microsoft Entra ID. The managed-configuration key `inferenceFoundryAuthFlow`, shown in the app as "Entra ID sign-in flow", decides how that sign-in runs. It is an enum, available since version 1.19367.0, with three values: `device-code`, `browser` and `broker`.

**Keep `device-code` if nothing blocks it.** This is the default. The app displays a code, and the user enters it at microsoft.com/devicelogin. Your Entra ID app registration must have **Allow public client flows** enabled.

**Pick `browser` if Conditional Access blocks device-code sign-in, or if public client flows stay disabled.** Sign-in runs in the system browser. Policies that block device-code sign-in do not affect this flow, and it works with **Allow public client flows** disabled. Register `http://127.0.0.1/callback` under **Mobile and desktop applications** in the app registration.

**Pick `broker` if Conditional Access device or token-protection policies apply.** The operating system's identity broker handles sign-in: Web Account Manager on Windows and Company Portal on macOS. The broker flow can satisfy those policies, and it needs its redirect URIs added to the Entra ID application registration. It does not work on Linux.

| Situation | Value | App registration work |
| - | - | - |
| Device-code sign-in is permitted | `device-code` | Enable Allow public client flows |
| Device-code sign-in is blocked by policy | `browser` | Register `http://127.0.0.1/callback` |
| Device or token-protection policies, Windows or macOS | `broker` | Add the redirect URIs |
| Linux devices | `device-code` or `browser` | As listed above |